**A "think harder" switch in the middle of a session**

Lena's data-cleaning assistant runs on the TypeScript Agent SDK in streaming input mode. Most steps are routine, but she wants a switch that raises the effort for a difficult step while the same session continues.

The `applyFlagSettings(settings)` method on the `Query` object, the value returned by `query()`, merges settings into the session's flag settings layer at runtime. It is available only in streaming input mode. The argument can include any `Settings` key, each given either its normal value or `null`.

One key, `effortLevel`, has an explicit list of accepted values: `'low'`, `'medium'`, `'high'`, `'xhigh'`, `'max'` or `null`.

```typescript
// q is the Query object
await q.applyFlagSettings({ effortLevel: "xhigh" });
// after the difficult step
await q.applyFlagSettings({ effortLevel: "low" });
```

The method returns `Promise<void>`.